Pushing a branch and opening a pull request use separate credentials in a Claude Managed Agents GitHub setup. The push runs through git with the repository's token, which Python code might read from `os.environ["GITHUB_TOKEN"]` and pass as `authorization_token`. The pull request is created by the GitHub MCP server's `create_pull_request` tool, and the repository token plays no part in authenticating it. The MCP server relies on an OAuth credential kept in a vault, which reaches the session when the vault's ID is listed in `vault_ids` on `client.beta.sessions.create`.